# Decision guide: is AI Fluency for Scientists (beta) the right course for you?

AI Fluency for Scientists is a Claude Academy course, in beta, that teaches a structured way to approach scientific work with AI. Four questions settle whether it fits.

**Is your field covered?** The course is written for working scientists in the life sciences. Bench researchers, computational researchers and clinical researchers are all in its audience. Prior experience with AI is not needed.

**Do you have the time?** There are 40 lessons, and together they take about 3 hours. A single lesson runs 2 to 7 minutes. Most lessons are hands-on exercises done in Claude, so plan to work rather than only read.

**Do you need a credential?** The course awards no completion badge. If a badge is your reason for enrolling, it will not give you one.

**Do you want these abilities and tools?** By the end, you should be able to:

- get help analyzing sensitive data without sharing that data;
- request answers you can check, where the code, assumptions and sources are shown;
- delegate an entire workflow and test whether its result deserves your trust.

You also finish with three things that you built yourself:

| What you build | What it does |
|---|---|
| A workspace | Claude already knows your research, so you stop explaining it |
| An agent | Finds new papers in your field and reports to you every week |
| A five-task benchmark | Shows whether a new model is better at your work |